**Recovering an MCP push subscription after a failure**

A server restart could make all of its clients return simultaneously, so the Model Context Protocol Events extension proposal (SEP-3415, created 2026-10-05) says that clients SHOULD pause for a random jitter before they reconnect. Reconnection applies when an HTTP connection is lost or a stdio server goes quiet. To resume, the client repeats the subscription it had and passes the most recent cursor it knows in a fresh `events/stream` request.